**Q: `WhoId` and `WhatId` keep confusing me. What goes in each, and what does crm-autopilot do if it can't tell which deal an activity belongs to?**

On a Salesforce activity, `WhoId` takes the `Id` of a Contact or Lead, and `WhatId` takes the `Id` of an Opportunity or Account. Either may stand alone, so a deal-only activity is valid and so is a contact-only one. The single constraint is that a Lead in `WhoId` requires an empty `WhatId`.

An activity with neither field set is orphaned and invisible from the deal. When the deal cannot be resolved, the `crm-autopilot` skill in Anthropic's small-business plugin logs the activity against the contact and says that the deal is unset.